After each supplier call, an event planner has Claude write a summary, copies it, opens Microsoft Teams, finds the right channel, pastes it and tags two colleagues by hand. Her employer runs a third-party (3P) deployment of Claude Desktop with Microsoft 365 connected.

Claude Desktop v1.24012.0 (2026-07-21) added Microsoft 365 Teams tools for 3P deployments that replace the copying. The tools can send to a chat, a channel or a thread, create a chat, and @mention people. She can ask, "Post this summary in the venue channel and @mention Lena and Omar," or have Claude create a chat for a new catering question.

Her email work gained something as well. The same release added formatted-body support for Outlook reply drafts, so a drafted reply to a supplier can have a formatted body.